"Accept artifact invites with your existing Claude account" is a Claude changelog entry dated December 10, 2026. It is filed under the product Claude, the feature Artifacts, and the account type Individual. The entry explains that an invite sent to an email address a person doesn't use with Claude can now be accepted with their existing account, when the artifact's owner is on a Pro, Max, or Ultra plan and within company domain restrictions.